**Proving a business location outside the US for Claude billing**

A Claude customer based outside the United States may want the billing address to differ from the payment method's address. To get that, the customer contacts Anthropic's Support team and shows that the requested location is the primary business location. For non-US customers, the proof is a VAT registration certificate, and the location on it has to match the one requested.